**Pulling plain text out of Deepgram's JSON before calling Claude**

Deepgram's output file holds a lot of information, but only the transcribed words are sent on to Claude for writing interview questions. After the file is parsed with Python's `json.load`, those words are reached by one lookup path:

```python
data = json.load(file)
result = data["results"]["channels"][0]["alternatives"][0]["transcript"]
```

The Claude Cookbook's Deepgram notebook, published April 10, 2024, wraps this lookup in a function named `get_transcript(transcription_file)`. It calls the function on `"transcript.json"` and stores the returned text in `message_text`.